# Self-test: what the server does with script calls

Try each question before reading its answer. All of them concern Claude Managed Agents sessions with async tools (beta, header `managed-agents-2026-04-01`), in which the agent starts scripts.

**1. Can a script open a network connection or read a credential directly?**
No. Files, the network, and credentials are reachable only through calls.

**2. You removed a tool, and a script calls it. Which event records the attempt?**
None. The call doesn't run, and the agent gets an error. The result is identical when the agent calls one of its tools outside a script. By contrast, a failed call to a tool of an MCP server that the API couldn't use can have events.

**3. Name the situations in which the server can delay a call.**
While other calls run or wait on you, and while the agent responds, lists the thread's scripts, or ends one of them.

**4. Your organization's sessions hit a rate limit during a script's call. Does the thread work on something else?**
No. The server retries the call later, and until then the thread does nothing else.

**5. Why might scripts pause with no rate limit involved?**
The server can pause them while the agent has a lot of unread output.

**6. Does a long-lived script get a fresh output allowance over time?**
No. Limits on a script's output and on its calls' results count across its whole life. Async tools change no limit's value except the time limit for a call that becomes an MCP Task.

**7. One script pushes the thread past the memory limit. Which script ends?**
One or more, and possibly not that one. The server closes their open calls, and the agent gets an error. Scripts, their data, and their open calls all count, and heavy memory use by other threads or sessions can lower the limit.